Retries in Anthropic's TypeScript Bedrock SDK switched to exponential backoff on 2023-10-25, and on 2023-12-06 the client gained the ability to take its base URL from an environment variable. Support for edge runtimes was improved on 2025-07-21. Those dates correspond to versions 0.3.0, 0.6.0 and 0.23.0 of the `@anthropic-ai/bedrock-sdk` package.